The Claude for Manufacturing supplier-quote-request skill says an alternate supplier cannot simply start shipping and has to be qualified first. Qualification involves sample parts, first article inspection, often a full PPAP (the automotive production-part approval package) and sometimes a site audit, and it takes weeks to months. Claude is told to state the expected requalification path with the candidate list, so nobody reads an alternate source as available next month. The skill gives this long lead time as the whole argument for starting a sourcing action off the back of a quality finding.